**Which words belong in the upgrade request?**

A developer of a grant-writing assistant wants renewable credentials for nonprofits that connected long ago. The first instinct is to keep the permission those nonprofits already granted and tack the renewal permission on after it.

That combination fails. In Linked billing, the beta Claude Platform OAuth feature that charges Claude usage to a customer's own Claude organization, the deprecated scope `org:billing_attribution` has to be sent alone. A pushed authorization request that pairs it with `offline_access`, the scope for refresh tokens, gets `invalid_scope`; pairing it with `billing:attribution` gets the same error. The upgrade approval drops the deprecated scope and asks for exactly:

```
billing:attribution offline_access
```

The app needs `billing:attribution` and **Offline access** turned on in the Claude Console's **Permissions** tab, plus a default workspace. Each nonprofit then approves again with its existing user profile, without being unlinked.